**Q: We'd like a plugin to be on by default in Claude Desktop, but some of our people won't want it, and I don't want it popping back after they get rid of it. Is there a middle setting?**

There is: `"auto_install"`. For a plugin you deploy to Claude Desktop on 3P through the system-wide `org-plugins/` directory, put this field in the plugin's manifest, `.claude-plugin/plugin.json`:

```json
"installationPreference": "auto_install"
```

The plugin then installs automatically, with no action from the user. If a user uninstalls it, it stays uninstalled, so their choice to remove it is kept. That puts it between the default `"available"`, where users install the plugin themselves, and `"required"`, where **Uninstall** is hidden and a removed copy is reinstalled at the next sync.